**What do I gain, and what do I give up, by keeping my project background in files for Claude instead of relying on its memory?**

A folder of files that Claude can open gives you exact control: it holds precisely what you put there. It is also portable, since you can share it or take it to another tool. The cost is upkeep, because you have to keep the folder up to date yourself. If your methods change, updating the files is your responsibility. Claude's memory makes the opposite trade. When turned on, it fills in as you work with no effort from you, but Claude chooses what goes in, so you need to read it from time to time.